# How to attribute MCP tool calls to a person when Claude Code runs on a cloud provider

Claude Code exports events through OpenTelemetry (OTel). This guide sets those events up to name the developer behind each Model Context Protocol (MCP) tool call.

**1. Check how sessions authenticate.** With a direct API key, Amazon Bedrock, Google Cloud's Agent Platform, or Microsoft Foundry, `user.id` identifies the installation and nothing more. Sessions signed in to a Claude apps gateway through `/login` carry user identity already and can skip step 2.

**2. Add identity for each user.** An administrator sets `OTEL_RESOURCE_ATTRIBUTES` per user in the managed settings file. The example below stamps an email address and a directory ID on every event:

```json
{
  "env": {
    "OTEL_RESOURCE_ATTRIBUTES": "enduser.id=jdoe@example.com,enduser.directory_id=S-1-5-21-..."
  }
}
```

Any team attributes belong in that same value.

**3. Turn on MCP call detail.** Two things are needed: the logs exporter and `OTEL_LOG_TOOL_DETAILS=1`.

```bash
export CLAUDE_CODE_ENABLE_TELEMETRY=1
export OTEL_LOGS_EXPORTER=otlp
export OTEL_EXPORTER_OTLP_PROTOCOL=grpc
export OTEL_EXPORTER_OTLP_ENDPOINT=http://localhost:4317
export OTEL_LOG_TOOL_DETAILS=1
```

MCP operations now yield structured events that hold details such as the server name, tool name, and call arguments next to the standard identity attributes.

**4. Read the calls.** Query `tool_result`, which covers MCP tool calls that ran without being interrupted. Each event has `tool_name` and `mcp_server_scope`. Its `tool_parameters` payload holds `mcp_server_name` and `mcp_tool_name`, and its `tool_input` payload holds the arguments that were passed.